Knowing what a Claude API request's input will cost before sending it requires knowing how many input tokens the prompt contains. A TypeScript program can get that number first and then turn it into a price estimate. The SDK method that supplies it is `client.messages.countTokens`, shown here for `claude-opus-5-6` with the planned `messages` and `system` values:

```typescript
const countResponse = await client.messages.countTokens({
  model: "claude-opus-5-6",
  messages: messages,
  system: system,
});
console.log(countResponse.input_tokens);
```